`POST /rest/api/3/version/{id}/removeAndSwap` deletes a version in Jira Cloud. It replaces `DELETE` on `/rest/api/3/version/{id}`, which is deprecated, as the jira-api skill in Anthropic's claude-tag-plugins repository notes. The plain version path still serves `GET` and `PUT` for one version. A neighbouring endpoint, `GET /rest/api/3/version/{id}/relatedIssueCounts`, reports issue counts broken down by `fixVersion` and `affectedVersion`.

```
POST /rest/api/3/version/{id}/removeAndSwap
GET  /rest/api/3/version/{id}/relatedIssueCounts
```